A subtitle-editing service queues large background jobs for Claude and checks on them in a tight loop. Its developer has two assumptions: background work is exempt from rate limits, and the spending cap is an exact ceiling.

Neither holds for the Message Batches API. Rate limits apply in two places: to the HTTP requests made to the Batches API, and to the number of requests within a batch that are waiting to be processed. The second limit concerns queued work, separate from how often the service calls the API.

The spend limit is configured per Workspace in the Claude Console. Batches might go slightly over it, because they run with high throughput and concurrent processing. The developer should pace calls to the Batches API, watch how much work is queued, and leave a little room between the Workspace spend limit and the real budget.